**Keeping the final stop reason of a stream in a variable (Python)**

Code that runs after a streamed Claude Messages API call often needs to branch on how generation ended. To have that value ready, a Python program walks through the stream's events inside the `with` block, ignores everything except `message_delta` events, and saves the reason only when it is set. The attribute it saves is `event.delta.stop_reason`.

```python
client = anthropic.Anthropic()
ending = None

with client.messages.stream(
    model="claude-opus-5-6",
    max_tokens=1024,
    messages=[{"role": "user", "content": "Name three rivers."}],
) as stream:
    for event in stream:
        if event.type == "message_delta":
            stop_reason = event.delta.stop_reason
            if stop_reason:
                ending = stop_reason

print(ending)
```